**Custom tools in the CopilotKit (AG-UI) quickstart**

Custom tools supply the visuals in the CopilotKit (AG-UI) quickstart: they render interactive charts inline in the conversation. The app is a personal finance assistant in a CopilotKit chat, with Claude Managed Agents (beta) running the agent loop in a server-side session. Developers can read and run the code in `managed-agents/copilot-kit-ag-ui`, a directory of the `anthropics/claude-quickstarts` GitHub repository.